**Q: Could I split it: keep the collector token in server-managed settings and set the endpoint per cloud environment for Claude Code?**

That split fails. Once a credential for the OpenTelemetry export is set in server-managed settings, Claude Code removes endpoint variables that were set outside managed settings, so an `OTEL_EXPORTER_OTLP_ENDPOINT` defined in the cloud environment's variables would be dropped. If your collector requires a credential, put the entire export in the server-managed `env` block: `CLAUDE_CODE_ENABLE_TELEMETRY`, the exporters, the protocol, the endpoint and `OTEL_EXPORTER_OTLP_HEADERS`. This applies to cloud sessions in Anthropic-hosted environments. Server-managed settings don't configure Claude Tag sessions, and the collector's domain still has to be reachable from the environment's network.